In a pull request for a radio station's playlist agent, a teammate proposes locking the rotation rules at the filesystem level by mounting an unwritable volume where the rules will appear. The reviewer should reject it.

The rules live in a memory store of Claude Managed Agents (beta), and the session runs in a self-hosted sandbox. There, your worker creates each store's directory under `/mnt/memory/` when it claims the session. Mounting a read-only volume at the store's path puts a directory there first, and the worker fails the work item if anything already exists at that path.

The supported approach is to attach the store with `access: "read_only"`, which stops uploads and makes `write` and `edit` refuse changes. To protect the local files as well, disable `bash` for the agent and give it no custom tools or MCP servers that write to the sandbox's filesystem.